# Comparison: `deniedModels` and `availableModelsMatch` in Claude Code

Claude Code's managed settings give admins two ways to keep a model from being used. Both work alongside `availableModels`, the list of models that are allowed, but they act on that list differently.

| | `deniedModels` | `availableModelsMatch` set to `exact` |
|---|---|---|
| What it does | It blocks specific models. | It makes each `availableModels` entry allow only the version it names. |
| Relation to `availableModels` | The block holds even when `availableModels` allows the model. | It restricts what each entry in the list allows. |
| What the admin names | The admin names the models to block. | The admin names, in `availableModels`, the versions to allow. |

The `deniedModels` setting suits the case where an admin knows which model should be off limits. Anthropic's changelog illustrates it with an example `managed-settings.json` file in which `deniedModels` blocks the model `claude-opus-5-5`. Under that configuration, `claude-opus-5-5` is blocked in Claude Code even if the list of available models allows it.

Exact matching addresses models that have not yet been approved. With `availableModelsMatch` set to `exact`, new releases stay blocked until an admin lists them in `availableModels`. Anthropic suggests this setting if a team approves each model before it is used.

An admin who wants to exclude one particular model names it in `deniedModels`. An admin who wants every new release held back until approval sets `availableModelsMatch` to `exact` and lists each version once it has been approved.